Three hundred lines of glue code sit in the backend of a library catalog assistant. They spot when Claude wants to search for a book, call the search function, package the answer, catch failures, and append everything to the message history before sending another request. The maintainer wants to stop owning that plumbing.

The tool runner, a beta feature of Anthropic's client SDKs for the Claude API, replaces it. It takes over the agentic loop, meaning the repeated cycle in which Claude calls a tool, receives the result, and continues. It also covers error wrapping and type safety. The maintainer defines the search function with the SDK's helpers and hands it to the runner, with no manual handling of tool calls, tool results, or conversation management. If the assistant later needs human-in-the-loop approval, custom logging, or conditional execution, the manual loop is the right choice instead.